Where should most paid spending go at the start of a campaign? One answer puts 60-70% of the paid budget into the channel a team has the highest confidence in, and holds back 15-20% to test new channels or tactics. Both figures are budget optimization principles from campaign-plan, the skill invoked by `/campaign-plan` in the marketing plugin of Anthropic's anthropics/knowledge-work-plugins repository.